Large code migrations at Henrik's game studio suddenly cost more and ran into rate limits. As administrator of the studio's third-party (3P) Claude Desktop deployment, he wants to cap how much one session does in parallel.

A likely cause is Claude Desktop v19.39161.1 (2026-12-17). It raised the number of subagents, the helper agents of a session, that can run at once from 20 to 64, or 32 with 4 GB of memory or less.

Henrik sets his own limit with `CLAUDE_CODE_MAX_CONCURRENT_SUBAGENTS` under `env` in Claude Code's managed settings. Two further steps depend on his setup. If this is his first managed setting, he also sets `parentSettingsBehavior` to `"merge"` to keep Desktop's policy. On Windows, if people use WSL sessions, he also sets `disableWslSessions` to `false` in machine policy.